A performance marketer at a consumer brand spends her mornings moving money between campaigns on several ad platforms. By the time she finishes one spreadsheet the numbers have changed, and the count of live ads keeps growing.

Advolve automates this kind of multi-platform advertising. According to Anthropic's guide "Building effective AI agents," Advolve uses Claude to orchestrate its entire digital customer acquisition process, managing millions of ads simultaneously across platforms.

Two mechanisms in the guide's description match her daily chores. Real-time data validation checks the data as it arrives, and dynamic budget allocation shifts spending among ads. The guide lists Advolve as its marketing example of an agent deployment, under the label of automated multi-platform advertising at scale.